**`betas` values for adding an MCP connector server mid-conversation (Python)**

`inline-tools-2026-09-15` is one of two beta headers that the Claude Messages API needs before an MCP connector server can join a conversation in progress. Its partner is an `mcp-client` header, `mcp-client-2026-09-15` or `mcp-client-2026-11-21`. Send just one of those two, and confirm that your platform accepts it. The pair is also required on the requests that continue the conversation. The feature is in beta. In the Python SDK, the headers are passed to `client.beta.messages.create` like this:

```python
betas=["inline-tools-2026-09-15", "mcp-client-2026-09-15"],
```